Late on a release day, Jun needs a deployment service account promoted to admin of one workspace, and wants a single terminal command instead of a new script.

The Claude API's Update Service Account Workspace Member endpoint can be called with curl:

```bash
curl https://api.anthropic.com/v1/organizations/workspaces/$WORKSPACE_ID/service_accounts/$SERVICE_ACCOUNT_ID \
    -H 'Content-Type: application/json' \
    -H 'anthropic-version: 2026-10-21' \
    -H "Authorization: Bearer $ANTHROPIC_API_KEY" \
    -d '{
          "workspace_role": "workspace_admin"
        }'
```

Jun sets `WORKSPACE_ID` and `SERVICE_ACCOUNT_ID` to the two IDs. The credential travels as a Bearer token, and despite the variable name `ANTHROPIC_API_KEY`, its value must be an OAuth access token with the `org:admin` scope, from `ant auth login --scope org:admin` or a workload identity federation rule. An Admin API key is not accepted. On success, `workspace_admin` replaces the account's current role in that workspace.